A team status-update bot adds a length limit meant for a single reply, and the first request fails:

```text
messages.3.clear_at: Extra inputs are not permitted
```

The field name is right. `clear_at` scopes a system message to one turn, a beta feature called turn-scoped system messages, and this error is what comes back when the beta header is missing. Send `mid-conversation-system-clear-at-2026-08-21` in the `anthropic-beta` header. With the Python SDK, call the beta endpoint and pass `betas`:

```python
client = anthropic.Anthropic()

response = client.beta.messages.create(
    model="claude-opus-5-6",
    max_tokens=4096,
    messages=[
        {"role": "user", "content": "Draft a migration status update."},
        {
            "role": "system",
            "clear_at": "next_user_message",
            "content": "Keep this reply under 50 words.",
        },
    ],
    betas=["mid-conversation-system-clear-at-2026-08-21"],
)
```

If the bot calls the InvokeModel API on Amazon Bedrock (`bedrock-runtime`), the same value goes in the `anthropic_beta` array of the request body instead.